The parts buyer at a heating and cooling contractor sees that a filter sold only a dozen units in four weeks, but she remembers the shelf sitting empty most of that time. What daily sales rate should she plan on?

Anthropic's small-business plugin covers this in its inventory-planner skill. The skill tells Claude to compute velocity, or units sold per day, over only the days the item was actually in stock. Out-of-stock days count as suppressed demand, not slow sales. In the skill's illustrative example, dividing 12 units by 28 days gives 0.43 per day and a wrong verdict of "slow mover, no reorder." The good version reads:

```
Merv 11 filter: 12 units in the 8 days it was actually in stock = 1.5/day.
Out of stock 20 of the last 28 days — that is suppressed demand, not slow sales.
Planning on 1.5/day.
```